An integration consultant is setting up an embedded Zoom Contact Center app for a client. To save time, she plans to copy the manifest from a public Zoom sample unchanged and use it in both her test and production setups.

The contact-center skill of the partner-built Zoom plugin for Claude warns about this in its samples validation. Some public sample manifests contain values that conflict with the expected Contact Center embedding configuration, and they "should be reviewed per environment."

The warning covers some manifests, not all, so the consultant has to check the one she has. She compares its values with the expected embedding configuration once for the test environment and again for production. Where the sample disagrees with current official docs, the plugin's guidance ranks the docs first and samples last.